A tutoring company's engineer, Aiko, handles two kinds of student questions. Some need a quick reply. Others are multi-step math problems where she would like to see the model's working. She asks whether one model can cover both.

When Anthropic announced the upgraded Anthropic Console, it described Claude 3.7 Sonnet as its "latest and most intelligent model to date." Anthropic said Claude 3.7 Sonnet can produce near-instant responses or extended, step-by-step thinking, and that this thinking is made visible to the user.

The same upgrade added support for Claude 3.7 Sonnet in the Console, so Aiko could work with the model there. The Console also let her optimize prompts for extended thinking and control its budget by setting a maximum number of thinking tokens.